**Seeing a full estimate or 1099 run worked through**

A worked case of year-end 1099 prep is available in `reference/examples/year-end-1099.md`, and its counterpart for quarterly estimated tax is `reference/examples/quarterly-estimate.md`. Common failure modes are treated separately, as Good / Bad patterns, in `reference/gotchas.md`. All three are reference files of tax-season-organizer, the skill in Anthropic's small-business plugin that prepares tax-season materials for an owner's accountant.